An accepted request to publish is logged the same way as an upload when it brings a new plugin into a Claude Enterprise organization. Whether the plugin comes from that request, from a Plugins API upload or from an upload in claude.ai, the Compliance API Activity Feed emits `claude_plugin_created`; a Git synchronization does not. The creation of the library marketplace by the first upload has its own name on the feed, `marketplace_created`.